**Moved to Claude Opus 4.7 and I get no thinking text through the TypeScript Agent SDK. Why?**

On Claude Opus 4.7 and later, the API default for thinking display is `"omitted"`. The SDK's `ThinkingConfig` type has an optional `display` field that takes `"summarized"` or `"omitted"`, and you need `"summarized"` to receive thinking content in `thinking` blocks:

```typescript
const thinkingConfig: ThinkingConfig = { type: "adaptive", display: "summarized" };
```

One exception matters if you also run older models through a cloud provider. On providers such as Amazon Bedrock and Google Cloud's Agent Platform, Claude Code doesn't pass `display` for the earlier models it recognizes. Those are Opus 4.6, Sonnet 4.6, Haiku 4.5 and earlier models, and they use their own default whatever you set.